**`subscriptions/listen` in MCP**

`subscriptions/listen` opens the stream on which a Model Context Protocol (MCP) client receives notifications in version `2026-07-28`. The request names the subscriptions that the client wants, such as `toolsListChanged` and `resourceSubscriptions`. The server answers with `notifications/subscriptions/acknowledged` and then streams `notifications/*` messages, each tagged with `subscriptionId`. Receiving resource update notifications requires opening this stream with the desired resource URIs.